**Are project tag totals stuck inside claude.ai, or can our BI tool have them too?**

*We'd rather not have someone retype numbers from an admin screen.*

They can leave claude.ai. A Claude Enterprise organization can get usage and cost by project and by project tag from its own systems. A project tag is a label on a claude.ai project, for example the tag key `team` with the value `legal`.

Decide how to treat chats and sessions before you compare figures. The spend by project or tag page under **Organization settings** in claude.ai already counts tags on chats and sessions in its totals. The reports you pull yourself can be made to include those chat and session tags as well, so include them if you want your BI tool to cover the same kinds of tags as that page.